Standing up a local cluster, building container images, applying manifests and producing a TLS certificate for the egress proxy (which relays agent requests to Anthropic's API) each call for a tool. Respectively, those tools are kind, which runs Kubernetes in Docker; docker; kubectl, which also inspects the cluster; and `openssl`. Together with an `ANTHROPIC_API_KEY` environment variable, they make up what is needed to run Tier 3, the Kubernetes tier of the Claude Agent SDK hosting cookbook, locally.